A property-management chatbot handles the first tenant message in a web service and hands follow-ups to a background worker. The two run under separate service accounts, and every follow-up fails with a 404.

The chatbot uses message threads, a beta Claude Messages API feature (header `message-threads-2026-08-12`) that holds a conversation server-side between turns. A thread belongs to whoever created it. Continuing from another organization or workspace returns `thread_not_found`, and so does continuing as a different user or service account. A thread made with a workspace key (legacy) remains with that key.

Both services should use the same workspace and the same API key, user, or service account for all requests of a thread. If the chatbot runs on Claude Platform on AWS, each request of the thread needs to be signed with credentials for the IAM role or IAM user that created it.